**Decision guide: .NET tool or Homebrew for the csharp-lsp plugin**

A developer adopting csharp-lsp has one choice to make, which is how to install the csharp-ls language server. The plugin lives in the `/plugins` folder of Anthropic's claude-plugins-official repository and brings C# code intelligence and diagnostics to Claude Code. Its README documents two installation routes.

| Route | Label in the README | Command |
|---|---|---|
| .NET tool | recommended | `dotnet tool install --global csharp-ls` |
| Homebrew | macOS | `brew install csharp-ls` |

**On a system other than macOS,** the .NET tool route is the documented one, since the Homebrew option is labeled for macOS. It installs csharp-ls as a global .NET tool.

**On a Mac,** both routes are available. The README's recommendation still goes to `dotnet tool install --global csharp-ls`, and `brew install csharp-ls` is the alternative for someone who prefers Homebrew.

**With either route,** the stated requirement is the same. The README lists .NET SDK 6.0 or later in its own Requirements heading, separate from the two installation methods, and it gives no exception for Homebrew installs.

**For questions about the server itself,** the README sends readers to GitHub, where csharp-ls is hosted in the repository razzmatazz/csharp-language-server. It also links to the .NET SDK download page at https://dotnet.microsoft.com/download.